On a podcast hosting platform, creators who automate their uploads can ask an assistant for help. The Go developer labels every retrieved help passage by hand, pasting a line such as "From: (link), article: (name)" above the text before sending it to Claude Opus 5.6 (`"claude-opus-5-6"`).

Those labels have dedicated fields in the Claude API's `search_result` block, the content block for text that your own system retrieved. In the Anthropic Go SDK, `anthropic.SearchResultBlockParam` has two string fields for them. `Source` records where the text came from, for example `"https://docs.example.com/auth"`. `Title` gives it a name, for example `"Authentication"`. The passage itself goes separately in `Content`.

```go
anthropic.NewUserMessage(
    anthropic.ContentBlockParamUnion{OfSearchResult: &anthropic.SearchResultBlockParam{
        Source:    "https://docs.example.com/auth",
        Title:     "Authentication",
        Content:   []anthropic.TextBlockParam{{Text: "Send the API key in the Authorization header."}},
        Citations: anthropic.CitationsConfigParam{Enabled: anthropic.Bool(true)},
    }},
    anthropic.NewTextBlock("How do I authenticate?"),
)
```

With citations enabled as shown, the cited text appears in `Citations` on each response `TextBlock`.